**Post-incident review: a "$20 deployment" that spent more than $20**

*Feature:* budgets on deployments in Claude Managed Agents (beta). A deployment starts sessions, and a budget caps spend measured at public list rates, called list cost.

**What happened.** The team created a deployment with this budget and recorded it in the plan as a $20 total:

```json
{
  "budget": {
    "type": "limit",
    "max_list_cost": { "amount": "2000", "currency": "USD" }
  }
}
```

The deployment started twelve sessions. Every one stayed under $20, and together they cost far more.

**Cause.** The amount was correct: it is a count of US cents in a string, so `"2000"` means $20. The scope was misread. The platform copies the cap onto every session the deployment starts, which gave each of the twelve runs its own $20 ceiling. Nothing in this setting limits the sum across runs.

**Response.**

1. An engineer sent an update with `"amount": "5.00"`. It failed with status 400, because the amount must be a positive whole number of cents and decimal forms are refused.
2. The retry with `"500"` ($5) succeeded. Deployments take the same `budget` object as sessions, on update as well as on create.
3. Two sessions that were already running kept their $20 caps. An updated deployment budget applies only to sessions started after the change.

**Near miss.** Someone suggested removing the budgets on those two sessions and attaching smaller ones. The second step would have returned 400 and left both uncapped, since a session cannot regain a removed budget. Only a deployment's budget can be cleared with `"budget": null` and set again later.

**Action.** Plans now list the figure as "cap per run" beside the expected number of runs.